**Q: I'm new to trial paperwork and keep seeing "unanticipated problem." What qualifies as one in a protocol written with Anthropic's clinical-trial-protocol skill?**

The skill, part of the anthropics/life-sciences repository, defines the term in protocol Section 8.4, per OHRP/FDA. An unanticipated problem involving risks to participants or others is any incident, experience or outcome that meets all three of these criteria:

1. It is unexpected, meaning it is not described in nature, severity or frequency in the protocol, consent form, investigator brochure or device labeling.
2. It is related or possibly related to participation in the research.
3. It suggests that the research places participants or others at greater risk of harm than was previously known or recognized.

An event that meets only one or two of the criteria does not fit the definition.